**My project mixes several programming languages and the change I need touches a lot of pieces. Can Claude Code make sense of that?**

Yes. Claude Code relies on Claude models to understand your code and reason about tasks. Claude can read code in any language, understand how components connect to each other, and figure out what has to change to reach your goal, so a mixed-language project is within its scope.

A change that touches many pieces counts as a complex task, and Claude doesn't treat those as a single move. It breaks the work into steps, executes them, and adjusts based on what it learns while doing so.